# Case study: one task, two kinds of page content

An application gives `claude-opus-5-5` the browser use tool (`browser_toolset_20260801`) and asks it to filter a product catalog by brand, then open a particular item. The page has a standard filter form and a heavily virtualized results list. One plausible run shows why both targeting styles exist.

**The form.** The page is large, so the first call is `read_page` with `filter: "interactive"`; passing a container's `ref` would also have narrowed it. On a typical page a tree read like this often costs fewer input tokens than a screenshot, and it returns element references such as `ref_4` that are ready to click. The form has a usable accessibility tree, so references are the better choice: they keep working if the layout reflows, and they reach controls that a pointer struggles to hit.

**The handoff.** The model sends a batch, several calls in one turn, to set the filter and submit. The application acknowledges each call in text without capturing images in between, because `claude-opus-5-5` typically ends a batch with `screenshot`, `read_page` or `get_page_text`. To save a round trip, it attaches a fresh screenshot as an extra content block on the final result. Had the final call been tab management, the block would have gone on the last result that was not.

**The list.** The tree says little about the virtualized rows, and the product images matter, so a screenshot is the right observation and coordinates are the fallback. The model zooms in to read a label and then clicks at (480, 615). That point is measured from the top-left corner of the rendered page in full-viewport pixels, with no window frame included, because `zoom` never changes the coordinate frame.